Sales teams working in HubSpot, Pipedrive, Zoho, Close, Attio or Apollo have ready-made connectors available for giving Claude access to those CRM and sales tools. Finance work is covered by a second group: Stripe, Adyen, Mollie, GoCardless and Wise, along with Bundesbank and VIES VAT validation. Both groups of connectors come from AnythingMCP, a plugin listed in the Claude marketplace that turns a business's APIs into tools for Claude.